According to the `cold-start-interview` skill in Anthropic's `legal-clinic` plugin (repository anthropics/claude-for-legal), immigration, criminal defense, domestic violence, family and some civil rights matters carry confidentiality and security expectations beyond the baseline. It cites adversary exposure risk, subpoena risk and safety risk for survivors. During setup, the law school clinic confirms whether any of its practice areas requires additional safeguards. The skill's examples are limiting what facts are put into sessions, additional redaction, and not using the plugin for a given case type at all.